**Q: Once candidate binders exist, how does the Binder Gauntlet use case statement say they get screened, and what do I receive at the end?**

The template statement in Anthropic's Binder Gauntlet guide (anthropics/life-sciences) has the model refold each candidate with structure-prediction programs first. It filters and clusters the candidates on two measures: the programs' interface confidence and agreement with the design model. The same screen is run on public control sequences, and each design's sequence liabilities and surface properties are profiled against public reference proteins. Three written products follow: a panel of designs with per-design scores, a validation and developability dossier, and a report that records both what was done and what was not checked.